**Worked example: mapping where refusals can appear in a Claude Platform application**

An engineer maintains a support tool that calls the Claude API directly, submits overnight batches and runs Managed Agents. The existing refusal handler covers only the direct calls. She extends it in four steps.

*Step 1: separate the topics.* Claude Platform treats refusals, fallback and fallback credit as related features for dealing with refused requests. Because each one has its own fields, rules and limits, she opens a separate work item for each.

*Step 2: list the surfaces.* A refusal has defined fields, and Anthropic describes when it arrives and how it shows in batches, threads, compaction and Managed Agents. Her tool uses batches and Managed Agents, so both go on the list beside the direct calls. Threads and compaction are noted for later, in case the tool adopts them.

*Step 3: record the category.* A refusal has a refusal category. For every category value, Anthropic specifies what it covers, which models return it and how to handle it. She builds a table with those three columns and compares the second column with the models that her tool calls.

*Step 4: look for a credit token.* Fallback credit involves a credit token that a refusal can have. Rules determine when a refusal has one, so her handler checks each refusal for a token. Before writing redemption logic, she looks up what a retry must match and how her mode and platform handle redemption, since handling is specified for each mode and platform.

The result is a handler plan that covers three surfaces, the category table and a token check.